**I've been telling Claude to conserve context on very long tasks so that it never runs out. Is that the right instinct?**

Anthropic's sample prompt for very long tasks points the other way: it encourages Claude to use its entire output context on the task. The one caution is about uncommitted work, which shouldn't be significant when the context runs out. The prompt also suggests planning the work clearly and continuing systematically until the task is done. Swap your conservation instruction for this:

```text
This is a very long task, so it may be beneficial to plan out your work clearly. It's
encouraged to spend your entire output context working on the task - just make sure you
don't run out of context with significant uncommitted work. Continue working
systematically until you have completed this task.
```